**Troubleshooting: a Claude Enterprise user gets only AI support**

**Symptom:** A member of a Claude Enterprise plan organization wants to open a ticket with Anthropic's human support team but is helped by AI support instead.

**Background:** The Support contacts setting lets the organization choose which members can open tickets with human support. It was scheduled to take effect for all Enterprise plan organizations on June 8, 2026. After that date, users who aren't designated as support contacts can only access AI support, which can answer many common questions instantly.

**Cause 1: the user was never designated.** This is the expected result of the launch defaults. At launch the feature is turned on and **Always include Admins and Owners** is checked, so Admins and Owners keep human support with no configuration work, while other users get AI support unless they are added to a designated group. If the person should have human support, add them to a designated group.

**Cause 2: the feature is turned off.** If nobody at all can reach a human, including Admins and Owners, look at the **Support contacts** toggle in organization settings. When it is off, no one is routed to a human, and all users in the organization receive AI support only. Turning it back on restores routing to human support for members of the designated groups.

**Cause 3: the checkbox was cleared.** If the affected people are Admins or Owners, see whether **Always include Admins and Owners** has been unchecked, since unchecking it removes their human support access.